A colleague pastes a snippet into chat: "this is the header we use for cheap retries." It reads `server-side-fallback-2026-06-01`, and it comes from a Claude API project. The developer receiving it maintains a patent-search tool on Amazon Bedrock, where refused queries get resent to another model along with a long cached brief.

She needs a different value. Fallback credit, the beta Messages API feature that bills the already-cached part of such a retry at the cache read price, has two header choices on Amazon Bedrock: `fallback-credit-2026-07-01` and `fallback-credit-2026-06-01`. Amazon Bedrock (bedrock-runtime) and Claude Models on Google Cloud (Google managed) share that pair, and neither `server-side-fallback-*` header is listed for any of the three.

She sends `fallback-credit-2026-07-01` on the first request and the retry, and adds the refusal's `fallback_credit_token` to the retry. On Amazon Bedrock that token is bound to her caller identity.